Where an organization keeps its data, and whether it may run Claude's sessions in the cloud, both affect adding repositories, plugins, credentials, or domain entries to a Claude Tag Bundle. The organization's Anthropic account team can say what changes are possible. In the Claude Tag API, which is in beta and restricted to Claude Enterprise organizations, storage outside the US shows up as a `503` on each attempt, while missing cloud-session enablement can show up as `403` `remote_sessions_not_enabled`. A higher-ranked restriction, when one also applies, decides the response.